**Q: Starting at `medium` and escalating feels safer than starting at `low`. Does it actually solve more?**

Not in Anthropic's measurement with Claude Opus 5.5 on a SWE-bench Pro subset, where the benchmark's own tests flagged failures. The re-run costs include the failed cheap attempts:

| Effort policy | Tasks solved | Cost per task |
| --- | --- | --- |
| `low`, failures re-run at `high` | About 97% | About $0.17 USD |
| `medium`, failures re-run at `high` | About 97% | About $0.24 USD |
| Everything at `high` | 95.3% | $0.29 USD |

At `low`, 13% of tasks failed the first pass. Both escalation policies reached about the same pass rate, and the `low` start cost a little over half of running everything at `high`. The approach needs a reliable checker and adds a second run's latency to each failure.